The maintainer of a chat bot for a board-game café keeps the dependency list tiny. Players type table requests in free text, and she already has a JSON description of the fields she wants back. Every parsing example she remembers pulls in Zod, which she would rather not add.

The Claude TypeScript SDK doesn't require it. Structured outputs make Claude's response follow a JSON schema, and `jsonSchemaOutputFormat()` wraps a plain schema so that `client.messages.parse()` accepts it:

```typescript
import { jsonSchemaOutputFormat } from "@anthropic-ai/sdk/helpers/json-schema";

const client = new Anthropic();

const response = await client.messages.parse({
  model: "claude-opus-5-6",
  max_tokens: 1024,
  messages: [{ role: "user", content: "Table for chess tonight? We're beginners." }],
  output_config: {
    format: jsonSchemaOutputFormat({
      type: "object",
      properties: { game: { type: "string" }, beginners: { type: "boolean" } },
      required: ["game", "beginners"],
      additionalProperties: false
    } as const)
  }
});

console.log(response.parsed_output);
```

The API returns a response that conforms to the schema. The helper adds no check of its own afterward, so any further validation belongs in the bot's code.